**Starting a Claude Code task locally and continuing on mobile**

A developer may want to kick off a task at their computer and then follow through on it from a phone. In Claude Code, the recommended route has a local half and a mobile half. On the local machine, the developer runs the CLI with the `--cloud` flag:

```bash
claude --cloud
```

Afterward, the place to pick up that task is the Claude mobile app.